Scope inheritance in Claude Tag means that bundles, the sets of access Claude uses in Slack, stack downward. The **Slack** scope is the baseline that every channel gets. A workspace inherits **Slack** and adds its workspace-level bundles. A channel receives **Slack**, its workspace's bundles, and any bundles added to the channel itself. One exception concerns channels shared across workspaces in an Enterprise Grid, where bundles on the channel or its workspace don't apply.